**I'm writing a little simulator to predict our Claude prompt cache hits. What's the read-side procedure I should model, including when it gives up?**

Model it per breakpoint, a breakpoint being a block marked with `cache_control`. The system computes the prefix hash at the breakpoint and looks for a matching cache entry. On a miss it moves back a single block and tests the prefix hash there, repeating until it matches or has examined 20 positions. The breakpoint itself is position one of the 20. An exhausted window ends the search, unless another explicit breakpoint exists, in which case checking resumes from there. Your simulator should only match entries that earlier requests wrote. On the Claude API, also collapse each run of consecutive `tool_use` blocks, or of consecutive `tool_result` blocks, into one position.